A greenhouse controller lets Claude open vents and start pumps through tools. Its developer finds that a pump function once ran on a call that Claude never finished writing, and the project's SDK dependency has been pinned since spring 2026.

The controller uses the tool runner, the beta helper in the Claude SDKs that executes tool calls automatically. In rare cases a response doesn't match its schema, and on models later than Claude 5.5 the stop reason `schema_enforcement_failed` can flag that turn. The runner normally leaves the tool calls of such a turn unexecuted. SDK versions released before August 26, 2026, are an exception: they can run those calls, including an unfinished one. The remedy for the greenhouse project is to move to the latest version of its SDK.